The Slack connector, introduced by Anthropic on October 1, 2025, connects a Slack workspace to Claude. Once Slack is connected, Claude searches three kinds of workspace content: channels, direct messages and shared files. It does this to find the context a user needs for better responses and for research carried out in the Claude apps.